Two versions of the same instructions to Claude are on a product manager's desk, and his engineers disagree about which one works better. He wants the team to measure quality instead of arguing from impressions before anything ships. Anthropic's GitHub repository anthropics/courses has a course on this subject called "Prompt evaluations." It is the fourth of the five courses there, and it teaches how to write production prompt evaluations to measure the quality of prompts. A prompt evaluation, in this sense, is something the team writes in order to measure how good a prompt is. The manager can point his engineers to the Prompt evaluations entry in the repository's README. Anthropic's suggested order puts it after Real world prompting and before Tool use.